Last quarter, a language-learning app's operations engineer created a new certificate authority (CA), but one install of the company's Claude Enterprise MCP tunnel (release 3.0.0 or later) still serves a certificate signed by the previous CA. The company uses its own server certificate. The engineer is about to fingerprint the newest `ca.crt` and ask an Owner to revoke the older entry.

That file would give the wrong answer. The fingerprint has to come from the `ca.crt` of the CA that signed this install's deployed `tls.crt`, and that CA might not be the newest one. From the directory holding the correct file:

```bash
openssl x509 -in ca.crt -noout -fingerprint -sha256 | cut -d= -f2 | tr -d : | tr A-F a-f
```

Revoking the older CA would make this install's requests fail immediately, until an Owner added the CA again or the engineer replaced it.